# Troubleshooting: a Claude Code cross-session message didn't arrive

Cross-session messaging lets Claude send text to another of your Claude Code sessions, using the `ListAgents` tool to find it and `SendMessage` to send. Begin by typing `/list-agents`, or its alias `/peers`. An unrecognized command means that the session lacks the feature, so go through the requirements, starting with `claude --version` (v2.1.224 or later on macOS, Linux and WSL 2, v2.1.234 or later on native Windows). A working command means that messaging is on and the cause is narrower.

| Symptom | Cause and action |
|---|---|
| Claude has no `SendMessage` or `ListAgents` tool | A permission deny rule removed them. |
| The send produced nothing at the other end | The receiving session's inbound controls can hold or drop a message. |
| A cloud session is missing | It appears only while this session is connected to Remote Control. |
| A session on another machine is missing | That session must run with Remote Control, and this one must be connected too. |
| An older cloud or other-machine session is missing | Claude Code reads those lists newest first and stops after a bounded number of pages. Claude can't message by name a session that fell past them. |
| An other-machine session is listed as `offline` | The message goes through and arrives only after that machine reconnects. |
| A cloud or other-machine session is listed as `can't receive cross-session messages` | The message stays on this machine, and the result under `SendMessage` begins `Not sent`. |
| An exchange paused or stopped after many replies | Type a prompt in the sending session to resume it. |